A translation agency resells its subtitle tool to customers on different clouds, and its engineer hoped that one hard-coded name for Claude Opus 4.5 would serve them all. The model ID depends on the platform, so a small lookup table is the fix.

Google Cloud needs the most care, because it has two offerings. Claude Models on Google Cloud (Google managed) uses `claude-opus-4-5@20251101`, with an at sign before the date. Claude Models on Google Cloud (Anthropic managed) uses `claude-opus-4-5-20251101`, with a hyphen, which matches the Claude API model ID. Microsoft Foundry and Claude Platform on AWS both use the undated `claude-opus-4-5`.

With three strings the engineer covers those four platforms. Claude Opus 4.5 is deprecated, and Claude Opus 5.6 is its recommended replacement.